**I have `$schema` as a PHP array. What do I wrap it in for Claude?**

*It's already loaded and valid; I only lack the SDK objects.*

Two `with()` calls, one inside the other. For structured outputs, which make Claude's response conform to your JSON schema, the Claude PHP SDK expects the array in the `schema:` argument of `JSONOutputFormat::with()`. That result then goes into the `format:` argument of `OutputConfig::with()`:

```php
use Anthropic\Messages\OutputConfig;
use Anthropic\Messages\JSONOutputFormat;

$outputConfig = OutputConfig::with(
    format: JSONOutputFormat::with(schema: $schema),
);
```

Both classes come from the `Anthropic\Messages` namespace. Hand the finished object to `$client->messages->create()` as `outputConfig:`. Before you do, check that every object in `$schema` has `'additionalProperties' => false`, and strip keywords that aren't part of JSON Schema, such as OpenAPI's `nullable`.